Five principles guide technical writing in the Engineering plugin of anthropics/knowledge-work-plugins. A writer should write for the reader, start with the most useful information, show rather than tell, keep the document current, and link instead of duplicating. The numbered list that states them belongs to the plugin's `documentation` skill.